**Questions and answers about the Clear Street plugin**

*What is it, and where is it listed?*
Clear Street is a plugin for researching and analyzing stocks and options. It has a page in the Claude marketplace, at claude.com/marketplace/plugins/clearstreet, where the description refers to it as Clear Street MCP.

*Does it cover only market information?*
No. According to the marketplace listing, Clear Street MCP also opens up a user's Clear Street account information. The listing's examples are balances, positions, orders, trades and portfolio history.

*How current is the market data?*
The listing describes it as "real time market data," and says that it is offered together with finance news and the account information.

*Which tools deal with markets and news?*
Five of the plugin's listed tools do. Market data has two, `get_market_data_snapshot` and `get_market_data_daily_summary`. Timing has two more, `get_market_hours` and `get_clock`. The fifth, `get_news`, matches the finance news that the listing mentions.

*What does the listing suggest doing with all of this?*
It proposes researching opportunities, analyzing portfolio performance and assessing risk scenarios. It also says that Clear Street MCP can be used to evaluate "sophisticated trading opportunities and hedging strategies."

*How does someone get it?*
The Clear Street page in the Claude marketplace carries an "Add to Claude" link, which opens in a new tab.